Delete Service Account Workspace Member, a beta organization endpoint of the Claude API, can be called with curl, passing the credential as a bearer token:

```bash
curl https://api.anthropic.com/v1/organizations/workspaces/$WORKSPACE_ID/service_accounts/$SERVICE_ACCOUNT_ID \
    -X DELETE \
    -H 'anthropic-version: 2026-10-21' \
    -H "Authorization: Bearer $ANTHROPIC_API_KEY"
```

Despite its name, the `$ANTHROPIC_API_KEY` variable must hold an OAuth access token with the `org:admin` scope, because Admin API keys are not accepted. `$WORKSPACE_ID` and `$SERVICE_ACCOUNT_ID` identify the membership to remove.